**Exceptions to `strict: true`**

`strict: true` turns on strict tool use in the Messages API, which makes the tool input Claude writes match the tool's `input_schema`. The match has three exceptions as of October 2026. Input can fail to fit the schema after a refusal. It can also fail when the response is cut off at `max_tokens`. The third case is an `enum` or `const` string that comes back in different capitalization.